Install as app, the beta Claude Desktop feature that installs artifacts as desktop apps, can be used in organizations that have zero data retention (ZDR) for Claude Code. An owner must first turn on two settings, Artifacts and Install as app. Once both are on, users can install apps, but those apps aren't covered by zero data retention.